Two developers on Nadia's team compare notes. One says Claude Code asks before every edit; the other says it changes files without a word. Nadia, their lead, suspects one installation is broken.

A likelier explanation is that their sessions are in different permission modes, which control what Claude may do without asking. Claude Code has several. Manual asks before editing a file or running a shell command. Accept edits makes file edits and common filesystem commands without asking, but other commands need approval. Plan mode explores without editing source files and compiles a plan first. Auto mode skips routine prompts while a background classifier checks most actions. Which mode a new session starts in depends on the Claude Code version and the settings, so Nadia should compare both developers' versions and settings files.